**`ANTHROPIC_API_KEY` and authentication errors in GitLab CI/CD**

`ANTHROPIC_API_KEY` authenticates a Claude Code job in GitLab CI/CD (beta) when the provider is the Claude API. It is stored as a masked CI/CD variable. If the job reports authentication errors, confirm two properties of the key: it is valid, and it has not expired. This check applies only to the Claude API, because jobs on Amazon Bedrock or Google Cloud's Agent Platform do not use this variable.